**Mid-conversation system messages: two common uses**

Mid-conversation system messages are `role: "system"` entries added to `messages` in the Claude Messages API, on supported models such as Claude Opus 5.6. One use is a policy or persona change deep in a session, where editing the top-level `system` field would reprocess the entire history. Another is per-turn context that needs system-level weight yet changes too often for the cached prefix: a freshness note, a session deadline or a change in tool availability.

```json
{"role": "system", "content": "From now on, write all SQL as parameterized queries."}
```